One test result out of many looks odd to a QA engineer, and she wants to isolate that attempt and see what it was. The skill-creator skill in Anthropic's claude-plugins-official repository keeps individual run results in the `runs[]` array of `benchmark.json`, the output of Benchmark mode.

Each entry has `eval_id`, a numeric eval identifier; `eval_name`, a human-readable name that the viewer uses as a section header; `configuration`; `run_number`, an integer (1, 2, 3...); and a nested `result` object. The schema's example also gives each run `expectations` and `notes`. Shortened, it reads:

```json
{
  "eval_id": 1,
  "eval_name": "Ocean",
  "configuration": "with_skill",
  "run_number": 1,
  "result": {"pass_rate": 0.85},
  "expectations": [
    {"text": "...", "passed": true, "evidence": "..."}
  ],
  "notes": ["Used 2023 data, may be stale"]
}
```

She finds the entry by its eval, configuration and run number, then reads the `evidence` for each expectation.